A widget that shows up as a blank rectangle with no error in the main console is most often failing on a CSP violation, which the `build-mcp-app` skill calls the #1 reason widgets silently fail. For the CSP and sandbox rules behind such failures, along with how to inline the bundle, handle images and follow the host's theme, the skill in Anthropic's `mcp-server-dev` plugin refers developers to `references/iframe-sandbox.md`.